**Joining, checking and leaving a session with the Zoom Video SDK for Linux**

Entering a session in the Linux Zoom Video SDK yields a pointer rather than an error code: the call is `joinSession(ZoomVideoSDKSessionContext& params)`, and its return type is `IZoomVideoSDKSession*`. The same pointer type comes back from `getSessionInfo()`. A true-or-false check of session membership comes from `isInSession()`, and exiting goes through `leaveSession(bool end)`, whose result is a `ZoomVideoSDKErrors` value. The class that declares all four is `IZoomVideoSDK`.

```cpp
void example(IZoomVideoSDK* sdk, ZoomVideoSDKSessionContext& context, bool end) {
    IZoomVideoSDKSession* session = sdk->joinSession(context);
    if (sdk->isInSession()) {
        IZoomVideoSDKSession* info = sdk->getSessionInfo();
        ZoomVideoSDKErrors result = sdk->leaveSession(end);
    }
}
```